**How to size a market with the initiating-coverage report template**

The initiating-coverage skill belongs to the equity-research plugin in Anthropic's anthropics/financial-services repository. Its report template handles market sizing inside the Industry Overview on pages 26-31, which consists of Industry Definition & Market Size, Competitive Landscape, Total Addressable Market, and Industry Dynamics. The steps below use the first and third of those four parts.

1. Write 2-3 paragraphs on the industry. State its definition and scope, the size of the market today, the rates at which it has grown historically, and the key trends and drivers.
2. Add a market size chart that begins with historical growth and continues through projected growth.
3. Fill in the calculation for the total addressable market (TAM). Give the current TAM for 2025, the projected TAM for 2030, and the compound annual growth rate (CAGR), then break the market down by segment.
4. Include a TAM growth chart that shows expansion over time by segment.
5. Narrow the total to the company's own opportunity. The sequence runs from total TAM to serviceable TAM, then to the share the company can realistically take, and finally to the implied revenue potential.

The template's placeholders for steps 3 and 5 look like this:

```
Current TAM (2025):              $XXbn
Projected TAM (2030):            $XXbn
CAGR:                            XX%

Segmentation:
- [Segment A]:                   $XXbn
- [Segment B]:                   $XXbn
- [Segment C]:                   $XXbn
```

```
Total TAM (2030):                $XXbn
Serviceable TAM:                 $XXbn
Company's Realistic Share:       XX%
Implied Revenue Potential:       $XXbn
```

The opportunity block starts from the 2030 figure rather than the 2025 one. These placeholders are only a guide to structure, since the template requires the report itself to be created as a .docx file with the DOCX skill and not as markdown.